**Claude reports no network in an older Chat conversation**

"The sandbox has no network access" is something Claude may say in a Chat conversation that existed before a device moved to Claude Desktop 2.42304.0 or later, in a third-party (3P) deployment. After that update, commands in the advanced file analysis sandbox can reach hosts listed in `allowedEgressHosts`, existing conversations included, and the configuration needs no change. If Claude still makes the claim, the user should start a new conversation.